A developer building a recipe-planning assistant is writing a cleanup job. He assumed that each conversation with his Claude Managed Agents agent disappears when the work ends, and he wants to confirm what remains after a run that used the agent's packaged cooking instructions.

Those packaged instructions are skills, the reusable filesystem-based expertise available in Claude Managed Agents (beta). Skills in Managed Agents are not eligible for zero data retention (ZDR). The single exception is self-hosted Managed Agents under Legacy ZDR.

His assumption about conversations is also wrong. A session in Claude Managed Agents is a stateful resource, and its transcript persists until it is deleted. If the cleanup job is meant to remove old meal-planning transcripts, it has to delete them explicitly.